`agent_toolset_20260401` is the tool type that enables the full built-in toolset of Claude Managed Agents (beta). Add it to the agent's `tools` when creating the agent. Once the toolset is included, every tool in it is on by default, so none of them has to be switched on individually. The minimal entry contains only the type:

```json
{ "type": "agent_toolset_20260401" }
```